The code `deletion_not_run` identifies one specific Compliance API 503. Its type is `overloaded_error`, and the code itself sits in `error.details.error_code`:

```json
{
  "error": {
    "type": "overloaded_error",
    "message": "The delete was not run, and nothing was deleted.",
    "details": {
      "error_code": "deletion_not_run"
    }
  }
}
```

Two calls produce it when they could not run: `DELETE /v1/compliance/apps/projects/{project_id}` on a project in the new projects experience, and `DELETE /v1/compliance/apps/chats/files/{claude_file_id}` on a file belonging to such a project. The failing request removed nothing, although an earlier request for the same project might have deleted some of its sessions.